**An in-flight request starts a run during the budget pause**

The budget of a Claude Managed Agents (beta) session is reached while one model request is still in flight, and that request goes on to start a dynamic workflow run. A handler that expects `status_running` to open every run's history may be surprised here, because this run might report `workflow_run.status_idle` first. Nor should the handler expect a single pause per run: repeated pausing and resuming is possible, and it shows up as alternating `status_running` and `workflow_run.status_idle` events.